An order can start from a plain request to Claude Duet, for instance "Order more shipping labels, same as last time." Claude Duet locates the item and requests approval, which the user gives after clicking "Review in Shop Pay." Payment then goes through on a one-time card limited to the amount approved. This sequence is how a purchase works with Shop Pay, Shopify's wallet, for Pro and Max subscribers in the US using the Claude Duet research preview.